Checking whether a Claude model can size its own reasoning means finding its ID in a list of eighteen. The Mythos entries are `claude-mythos-preview`, `claude-mythos-5`, `claude-mythos-5-1` and `claude-mythos-5-2`, and the Fable entries are `claude-fable-5`, `claude-fable-5-1` and `claude-fable-5-2`. Haiku appears as `claude-haiku-5-5`. Sonnet is covered by `claude-sonnet-4-6`, `claude-sonnet-5`, `claude-sonnet-5-5` and `claude-sonnet-5-6`. For Opus the IDs are `claude-opus-4-6`, `claude-opus-4-7`, `claude-opus-4-8`, `claude-opus-5`, `claude-opus-5-5` and `claude-opus-5-6`. Each of these supports adaptive thinking on Claude Platform.